When a film production company wraps a shoot, its coordinator opens each claude.ai project by hand, saves the attachments, and removes the leftovers. A developer is asked to turn that afternoon of clicking into a script.

The Compliance API covers both halves for a Claude Enterprise organization like this one. It can read chat content, files, and project attachments, and it can delete chats, files, and projects on demand. The script can first retrieve what the production wants to keep and then issue the deletions.

These operations require a Compliance Access Key carrying the relevant scope. An Admin API key, which can query the Activity Feed, is not enough for them. The content endpoints sit under `/v1/compliance/*`, serve Claude Enterprise data only, need the `anthropic-version` header on each request, and share a limit of 600 requests per minute per parent organization.